Amara, a technical lead planning a corporate training portal, has three open questions about small-group rooms in Zoom meetings: what her embedded web view supports, where example calls can be found, and what applies across platforms. She wants a file to read for each.

The Component View breakout rooms reference in the partner-built Zoom plugin, part of Anthropic's knowledge-work-plugins repository, points to three files:

- `meeting-sdk/web/component-view/SKILL.md` holds the feature support table and the Component View reference. Component View is the Meeting SDK web view that uses `ZoomMtgEmbedded`.
- `meeting-sdk/web/client-view/SKILL.md` covers Client View, whose examples often show breakout room API methods on `ZoomMtg`.
- `meeting-sdk/references/breakout-rooms.md` has the cross-platform breakout room notes.

When Amara reads the Client View examples, one warning from the reference applies: parity between views should not be assumed, so any API she needs must be confirmed for the view her portal uses.